Teams that still depend on a retired Claude model can check which cloud platform is exempt from the retirement. Claude Models on Google Cloud (Google managed) is the exception for three models: Claude Opus 4.1, Claude Opus 4 and Claude Sonnet 4. Bedrock is a second exception for Claude Opus 4.1. Amazon Bedrock (bedrock-runtime) is the exception that applies to Claude Sonnet 4.5.